Why does multiplayer AI matter? What turns an agent into a teammate? How does a multiplayer agent differ from traditional AI tools, and what does a strong team of humans and agents look like? These questions, along with the shift to multiplayer AI itself, are covered in a beta course on Claude Academy named "Building effective human-agent teams (beta)".